Leading a group in the Model Context Protocol (MCP) community is possible without being a Maintainer, because the job centers on coordinating and facilitating and not on merging changes. The people who do it are called Working Group (WG) Leads and Interest Group (IG) Facilitators, a special form of leadership described in the MCP Contributor Ladder, SEP-2148, from 2026-01-15 (Final, kept as a historical record). Anyone looking for how groups meet, decide, tier their participants and move through their lifecycle should read SEP-2149: MCP Group Governance and Charter Template.